# Worked example: a campaign tracker in Claude Sheets

Priya leads a marketing team on a Team plan, where Claude Sheets, the beta spreadsheet built into Claude, is on by default. In a chat she writes, "Build a campaign tracker with owners, dates, and status," and Claude creates a working sheet.

**Step 1: getting the spend figures in.** Priya would like the sheet to stay current with an app she has connected to Claude. Claude Sheets has no live feed from connected apps, so she imports her figures as a CSV file.

**Step 2: tagging channels.** One campaign runs on email and social at once, and a dropdown that allows several selections would describe that neatly. The beta doesn't have multi-select dropdowns yet. Priya makes one column per channel and adds checkboxes by right-clicking a cell, selecting "Insert," and selecting "Checkbox." Status needs only one value per row, so it gets an ordinary dropdown.

**Step 3: charting.** She selects the spend cells, selects "Insert chart" in the toolbar, and picks a bar chart. Line and pie charts are available too. For a less common view she could describe the chart she wants and select "Make this chart," because Claude can generate a wide range of other chart types. Work that Claude does counts toward her plan's usage limits.

**Step 4: reporting.** Priya had planned a slide deck that drew its numbers from the tracker. A sheet can't serve as a data source for a deck, a doc, or a dashboard, so she opens the sheet, clicks "Share," and gives her teammates "Can edit" access to the tracker itself.